**Q: Can the first-pass review happen automatically, so it's waiting when new contracts come in?**

Yes, with a scheduled task in Claude Cowork. Either ask Claude to set one up or open **Scheduled** in the sidebar. This request runs `/review`, the Commercial Legal plugin's playbook review skill, every weekday morning:

```
Set up a scheduled task for weekdays at 9am: check Contracts/Intake for new files and run /review on each one, writing the clause table and redlined draft to a subfolder named for the counterparty.
```

Each weekday at 9am, the task checks `Contracts/Intake` for new files, reviews each one, and writes the clause table and redlined draft to that counterparty's subfolder.